A QA engineer at a beekeeping-records app needs a test plan for the endpoint that trades Claude agents' signed tokens for access tokens, with one failing case per rule.

These are workload authorization grants from Claude Managed Agents (beta, by request). The authorization server issues nothing until all ten checks have run:

1. `iss` exactly matches a stored customer issuer.
2. The signature verifies with the `kid` key, and `alg` equals that key's (currently `ES256`; never `none` or HMAC).
3. `typ` is `oauth-wag+jwt`.
4. `aud` is exactly the server's issuer.
5. The current time is between `nbf` and `exp`.
6. `resource` is an MCP server the customer may use.
7. `aud_tenant`, if used, is present and names that customer's account.
8. The customer's policy allows the agent.
9. The requested or default scope is allowed.
10. The `jti` has not been accepted before.